**30,000 bytes per skill, eight skill lines per `REVIEW.md`**

Thirty thousand bytes is the ceiling for a single skill file included in pull request reviews, and the frontmatter is part of that total. Eight is the most skill lines allowed, and writing `@.claude/skills/api-review/SKILL.md` twice uses two of them. Both rules govern skills included from the root `REVIEW.md` in Code Review, a Claude Code feature. Each included skill also takes up room in the shared budget of eight files and 150,000 bytes that applies to all `REVIEW.md` includes.